**Q: Has anyone checked that Clio's output is actually private, or is that just the design goal?**

Anthropic has checked it. The company has conducted extensive testing, auditing and benchmarking on Clio, its system for aggregated, privacy-preserving analysis of usage data, to validate that the outputs contain no identifiable private information. That validation applies when Clio is used for research or for analyzing product usage in aggregate. It is not a claim about the different, safety-focused version of Clio, whose results can be linked back to individual accounts. Anthropic's research paper on Clio gives detailed information on the privacy evaluations and on the system's architecture.